Three to five days was the time an initial deal-analysis package for merger arbitrage once required; by September 2026 it needed under a day, including an agent run of about 30 minutes. The package covers a newly announced deal's likelihood of closing and expected timing, its main economic and legal terms, its conditions and milestones, and the points where an investor must exercise judgment. No material output is relied on without human review. These figures come from Charlie Flanagan, who is Chief AI Officer of Balyasny Asset Management, where the agents do this work.